**Q: We pull from Postgres and load into Snowflake through Celigo. I gather the Celigo plugin for Claude writes SQL for both databases. Have I got that right?**

You have. The `/celigo-sql` slash command in the Celigo plugin, listed in the Claude marketplace, writes SQL for a Celigo RDBMS export or import, with the right dialect and Handlebars. Both of your databases are among the six that the listing names: Snowflake, SQL Server, Postgres, MySQL, Oracle, and BigQuery. The command therefore applies to the export from Postgres and to the import into Snowflake.